One log message is easy to blame wrongly when an MCP tunnel on Claude Platform (research preview) has connection trouble. It comes from cloudflared, the component that connects out to the tunnel edge, and it only offers a hint for tuning QUIC. The message is the warning about UDP receive buffer sizes. Because it is not an error, treat it separately from the common causes of a failed connection, which are a bad `TUNNEL_TOKEN` or blocked outbound traffic on port 7844.